Two workspaces serve a sheet-music annotation product on Claude Platform. One has Enterprise Frontier Safeguards (EFS) on and the other doesn't. When a request in the second one is refused, the developer assumes that a routing bug sent it to the wrong place, because the code reads `access_transparency_not_approved`.

The code alone doesn't show that. It is one of three approval codes, found in `error.details.error_code`, that a workspace with EFS on can return with a 400 error, alongside `storage_not_approved` and `human_review_exemption_not_approved`. The platform's workspace without EFS can return `access_transparency_not_approved` too.

Error handling should therefore expect this code from both workspaces. For requests in the workspace without EFS, the developer follows Anthropic's "Customers without EFS" guidance.